A sales team's assistant chats with reps and saves a recap of each client call as a file. The developer added a conciseness line for chat, and replies became short. The saved recaps still run for pages, with repeated summaries and boilerplate headings.

On Claude Opus 5, written deliverable length is separate from conversational verbosity. Files the model writes to disk, including reports, Markdown documents, and summaries, are often longer than on prior models. A product that includes Claude-authored documents needs its own explicit length calibration:

```text
Match the length of written documents to what the task needs: cover the substance, but do not pad with filler sections, redundant summaries, or boilerplate.
```

The developer keeps the chat conciseness line and adds this one beside it, so that Claude Opus 5 has guidance for both replies and recap files.